**Decision guide: QuickDesign's Spy Brands search found nothing**

When `quickdesign spy brands --search` returns `[]` from Spy Brands, QuickDesign's competitor ad library, the QuickDesign skill has Claude work through three questions.

**Is the miss real?** The v0.5.3 search fix handles diacritics and prefix/suffix wrapping, so `flufie`, `myflufie` and `https://myflufie.com` all match `Flufié`. The BFF (QuickDesign's backend service) that the CLI is hitting may not have deployed v0.5.3 yet, so for a name with unusual characters Claude tries a few variants first:

```bash
quickdesign spy brands --search "flufie"
quickdesign spy brands --search "flufié"
quickdesign spy brands --search "myflufie"
```

Three empty results mean the brand is not indexed.

**What did the user want?**

| Intent | Typical request | Claude's response |
|---|---|---|
| Ad-seeking | "get me ads from X" | The missing brand blocks the task, so proceed to confirm and add. |
| Exploratory | "is X in the library?" | Report the miss and mention adding as one option, without pushing. |

**Has the user agreed?** Neither intent permits an add without confirmation. For a user who wants ads, Claude presents three choices with the AskUserQuestion tool. The recommended one is to add the brand now, which means researching its Facebook page, registering it and scraping the first batch of ads in about 10 seconds. The others are to try a different spelling, or to skip by picking another brand or aborting.

The skill insists on this gate because the add endpoint is paid, auth-only and has no rate limit. An add also reaches Meta Ad Library and inserts a public-DB row, and wrong entries need manual cleanup until `spy remove` ships.